**How much calendar time should I block for giving a Claude workspace its first customer-owned bucket? My manager wants numbers.**

Three numbers apply under Enterprise Frontier Safeguards (EFS, in beta) when a workspace with no bucket starts storing Sealed Safety Data in your Amazon S3 bucket:

- **10 minutes:** the change usually takes effect within this time, though it can take longer.
- **2 hours:** if the change also turns off Anthropic Human Review, that can take up to this long. Anthropic's review team might still review the workspace's data until then.
- **4 hours:** if no new objects have appeared under `slab/` or `safeguards-data/slab/` this long after the change, contact your Anthropic account team.

Also allow 10 minutes of test-only requests, with no sensitive data, after the first new objects arrive.